Shutting down a Zoom Contact Center channel on Android covers three separate needs, and the lifecycle guide in the Zoom plugin in Anthropic's knowledge-work-plugins repository names a call for each. Ending an engagement, when that is needed, uses `endChat` or `endVideo`. Stopping callbacks uses `logoff()`. Releasing the service during teardown, for example in `onDestroy`, uses this call:

```
releaseZoomCCService(key)
```